The Affinity MCP server connects Claude to the Affinity by Canva desktop app, and it is enabled from within Affinity. Its Claude marketplace listing gives two steps. The user first opens Affinity by Canva and then goes to Settings, where the MCP Server configuration options are found. The server is only active while both Claude desktop and Affinity are running.